An administrator might expect Anthropic-managed storage to take over when a customer's Amazon S3 bucket stops accepting writes. That doesn't happen under customer-owned storage for Enterprise Frontier Safeguards (EFS), which is in beta. What Anthropic does is attempt the writes again, and those attempts end after a limited time. The data handled this way is the workspace's Sealed Safety Data.